**Binding keys for the band above the prompt and for mod panes**

When keyboard focus in Claude Code sits on a pane that a mod has drawn, shortcuts in `keybindings.json` are scoped with the `Pane` context; for an input field or select inside that pane, there is `PaneField`. Focus on the band above the prompt, or on one of its buttons, corresponds to `AbovePrompt`. Two contexts span both locations: an input field in the band or a mod's pane matches `AbovePromptInput`, and a select in the band or a mod's pane matches `AbovePromptSelect`.